**I installed Claude Desktop and opened the Code tab expecting it to complete my code as I type. Where do I switch that on?**

There's no switch, because the Code tab (Claude Code in the Claude Desktop app) has no inline, autocomplete-style code completions. You work with it by conversation: you describe what you want in a prompt, and Claude makes explicit code changes.

It does offer a different kind of suggestion. After Claude replies, Desktop can suggest the next prompt you might send. That suggestion is a message for Claude, not code completed inside your editor.